**Q: We've run our docket in Anaqua for years. If I connect it to the IP Counsel plugin in claude-for-legal, I'd expect the portfolio skill to add its own computed deadlines on top of what Anaqua has. Does it?**

It is instructed not to. When an IP management system such as Anaqua or CPA Global is connected, the initialise mode of the `/ip-legal:portfolio` skill tells Claude to pull the portfolio through that integration. The IP system is treated as authoritative: the skill's register, `portfolio.yaml`, mirrors it and adds no deadlines that the system doesn't already have. In your setup, Anaqua's docket stays the record, and the register serves to organize and surface that data, not to replace it.